After changing login form validation, a developer needs to confirm that bad input produces the right error messages. Instead of clicking through by hand, you can have Claude open `localhost:3000`, submit the form with invalid data, and describe what happened. Claude visits the local development server, works the form in a visible browser window, and tells you what it saw. The feature that makes this possible is Claude Code's Chrome integration, started in the CLI with `claude --chrome`.